**Q: I've got working Claude API code. If I move to Claude Models on Google Cloud (Anthropic managed), do I have to rewrite my payloads and stream parser?**

No. Claude Models on Google Cloud (Anthropic managed), the Anthropic-operated Claude API reached through a Google Cloud project, keeps the Claude API's wire format. Request bodies are the same, streaming is the same, and responses are the same, so your payload builders and stream parser carry over. The `anthropic-version` and `anthropic-beta` headers are also the Claude API's.

The URL is what differs: requests go to the host `claude.googleapis.com`. In SDK code, the Google Cloud client builds the endpoint for you, so don't write it by hand. A matching format doesn't guarantee matching features, so check per-feature availability for this platform separately.